**Where's the resume endpoint? I have a Managed Agents session sitting at `budget_reached` and can't find a call to unpause it.**

The ordinary session update does that job. A Claude Managed Agents (beta) session paused on its budget continues when you update the budget in one of two ways. You can set a new `max_list_cost` that is strictly greater than the list cost consumed so far, or you can remove the budget, which is irreversible for that session.

As soon as the update is accepted, the work that the budget paused picks up by itself, and your client sends nothing further for it. The exception is a workflow run that an interrupt paused. That run stays paused after the update until you send a `user.message` asking the agent to continue its runs.